`docker restart` is the command that the `verify` skill for the computer-use-demo in Anthropic's claude-quickstarts repository warns against. Restarting the `cu-verify` container fails on a stale X lock and produces the error `tint2: could not open display`. The skill's instruction is to recreate the container instead, for example after sources were replaced with `docker cp` once a Streamlit session had already run. Its setup commands remove the old container with `docker rm -f cu-verify` before `docker run`.